**`timeout_error` and the streaming Messages API**

`timeout_error` is the type the Claude API assigns to timeouts. Status 504 carries it when a request times out while processing. Other statuses can carry it as well, such as a 500 returned when the server's time limit is reached before the response starts. For Messages API requests that run a long time, switch to the streaming Messages API, which delivers the response over server-sent events.